Years of clinic tallies sit in mismatched spreadsheets on a records manager's drive, and nobody consults them when choices are made. She assumes that better decisions will require collecting something new. The International Rescue Committee (IRC) took another route: it left data collection at Ministry of Health facilities unchanged and altered only the visualization, using Claude Enterprise to build an offline HTML dashboard that reads facility Excel files. Kristy Crabtree, the IRC's global lead of technology for programs, described the value in Anthropic's customer story on the IRC: "One of the most exciting parts of this is that it's going to let us turn data we already had but couldn't visualize into something we can actually use to make the decisions that we want to make."